Sealed Safety Data is a type of data that is encrypted twice in a Claude Console workspace using both customer-owned storage and a customer-managed key (CMEK). Anthropic first encrypts the content under your CMEK, the key attached to the workspace, and then writes it to your bucket. Your storage service encrypts the stored object a second time under the bucket's key. After the CMEK stops working, Anthropic can't decrypt that content, regardless of the state of the bucket's key.